**GitHub MCP server plus a mounted repo in one Managed Agents session. One credential setting or two?**

Two. In the Claude Managed Agents beta, the credential for the GitHub MCP server is stored in a vault, the store for MCP server secrets, and reaches the session through `vaultIDs`. The repository mount has its own `authorization_token` field on its entry in `resources`. Both appear in the same PHP session call:

```php
$session = $client->beta->sessions->create(
    agent: $agent->id,
    environmentID: $environment->id,
    asyncTools: ['type' => 'enabled'],
    vaultIDs: [$vault->id], // GitHub MCP credential
    resources: [
        [
            'type' => 'github_repository',
            'url' => 'https://github.com/org/repo',
            'mount_path' => '/workspace/repo',
            'authorization_token' => 'ghp_your_github_token', // repository mount
        ],
    ],
);
```